A vault is how a session in Claude Managed Agents (beta) receives credentials for MCP servers. The servers themselves are declared separately, on the agent. This split differs from the Claude Agent SDK, where `mcp_servers` (`mcpServers` in TypeScript) is configured and authenticated in one place. When you migrate, divide that single setup in two: the server declarations go to the agent definition, and the credentials go to a vault supplied on the session.